The AWS CLI can print `Unable to locate credentials` or `You must specify a region` when Claude Desktop runs it in an SSH `ProxyCommand` on macOS or Linux, even though the same connection works in a terminal. In that situation the command may be missing the shell's AWS credentials along with `AWS_PROFILE` and `AWS_REGION`. Those values don't reach the `ProxyCommand` whenever the shell exports `AWS_CREDENTIAL_EXPIRATION`, `AWS_SECURITY_TOKEN` or `AWS_SESSION_TOKEN`.